A piano teacher named Olu has just taken on three new students and started selling lesson books. He wants an easy way to ask families to pay and to nudge those who forget, but he worries about a message reaching a parent with the wrong amount before he has looked at it.

With the Intuit QuickBooks Plugin for Claude, Olu can add the families as customers and the lesson books as products. He can then generate and send payment links and reminders. On his worry, the listing on claude.com says this happens "always with a clear preview and your confirmation before anything goes out." By that account, Olu sees each link or reminder first, and nothing is sent until he confirms it.